`.telemetry/` is the directory where the Product Tracking Skills plugin, a product analytics workflow in the Claude plugin marketplace, stores all of its artifacts. The plugin puts them there so that they can be kept under version control next to the application's code, in the same way as the rest of the project's files.